"Bottom-up discovery, top-down scale" is how Anthropic's guide "Deploying Claude across your organization" describes the pattern for scaling Claude Cowork. Teams first experiment and find what works for their function. What works is then provisioned org-wide through admin-managed plugin marketplaces, with version control and the ability to push improvements to everyone at once. The guide says tribal knowledge gets encoded and reused this way instead of walking out the door when someone leaves.